Starting from a blank repository, the developer of a genealogy service wants family letters and diaries to be searchable by meaning. Tutorials found online mention many model names, and she wants a shortlist of only the current ones.

Searching by meaning calls for text embeddings, numerical representations of text. Anthropic does not provide an embedding model for Claude Platform; Voyage AI by MongoDB is one outside provider. Its latest generation of text embedding models has five members, each with a 32,000-token context length:

- `voyage-4-large`: the best general-purpose and multilingual retrieval quality
- `voyage-4`: a balance of quality and efficiency
- `voyage-4-lite`: optimized for latency and cost
- `voyage-code-4`: code retrieval and agentic coding applications
- `voyage-4-nano`: open-weight and self-run, not available through the Atlas Embedding and Reranking API

Names such as `voyage-3-large` and `voyage-3.5` belong to the previous generation.